Rotation of a connect token or certificate authority (CA) on a Claude Enterprise MCP tunnel takes two ordered steps. First, deploy the new credential; the tunnel accepts more than one connect token and more than one CA, so old and new can coexist. Second, an Owner or Primary Owner goes to **Organization settings > Tunnels** in claude.ai, opens the tunnel's page, and picks **Revoke** from the three-dot menu of the old token or CA.